A translation agency's internal tools have piled up on different model versions over time, and the developer tidying the chargeback script wants fewer price entries to maintain. Five Opus versions can share one entry. On the Claude API, Claude Opus 5, Claude Opus 4.8, Claude Opus 4.7, Claude Opus 4.6 and Claude Opus 4.5 have identical rates.

In USD per million tokens (MTok), base input is $5 and output is $25. Writing a prompt prefix to the 5-minute prompt cache costs $6.25 / MTok, writing it to the 1-hour cache costs $10 / MTok, and a cache hit that reads it back costs $0.50 / MTok. The shared entry should not include Claude Opus 5.6 or Claude Opus 5.5, which charge $4 / MTok for input and $20 / MTok for output.